Claude Platform on AWS serves List Skill Versions, the endpoint that lists one skill's versions, at `aws-external-anthropic.$AWS_REGION.api.aws`. The curl call signs the request with SigV4 through the `--aws-sigv4` option, supplies the AWS access key pair with `--user`, and adds a session token header and an `anthropic-workspace-id` header.

```bash
curl https://aws-external-anthropic.$AWS_REGION.api.aws/v1/skills/$SKILL_ID/versions \
    -H 'anthropic-version: 2026-10-21' \
    --aws-sigv4 "aws:amz:$AWS_REGION:aws-external-anthropic" \
    --user "$AWS_ACCESS_KEY_ID:$AWS_SECRET_ACCESS_KEY" \
    -H "x-amz-security-token: $AWS_SESSION_TOKEN" \
    -H "anthropic-workspace-id: $ANTHROPIC_AWS_WORKSPACE_ID"
```